**Project setup for the one-minute wait in a Rust batch poller**

Between calls to `batches.retrieve`, which re-fetches a batch from Claude's Message Batches API in the Anthropic Rust SDK, a poller sleeps for a while before asking again:

```rust
tokio::time::sleep(std::time::Duration::from_secs(60)).await;
batch = batches.retrieve(&batch.id).await?;
```

That sleep depends on a Tokio feature that the project has to turn on. The feature is called `time`, and running `cargo add tokio --features time` adds it.